**When stored history can't be relied on after a refusal**

Sending only the newest part of a conversation stops being enough once a refused turn changes models. If server-side fallback produced a response and it paused, that response was never saved to the thread, so resuming takes its token plus every message. If the client itself retries elsewhere with a refusal token, every message goes along too, either in a new create request or with `thread` omitted. Both rules concern message threads used with Resumable Messages, a Claude API beta.